**Questions and answers: analysis and review with Financial Analysis for Claude**

*What is Financial Analysis?*
It is a plugin listed in the Claude marketplace, and it offers core tools for financial modeling and analysis.

*Which tools does its listing name?*
There are six. DCF (discounted cash flow), LBO (leveraged buyout) and 3-statement models appear alongside comps (comparable company analysis), competitive analysis, and deck QC (quality control).

*What does the listing say the plugin is for?*
Its one-sentence description reads: "Build DCF models, run comparable company analysis, structure LBOs, and review financial models and pitch decks."

*How might someone ask for a comps analysis?*
Under the label Comps Analysis, the listing offers this wording: "Run a comparable company analysis for Stripe against public fintech peers". Stripe is the company under study, and public fintech companies form the group it is compared with.

*Are comps and competitive analysis the same entry?*
No. The listing names them as separate items among the six tools. Comps has a labeled example prompt there, and competitive analysis does not.

*What does a deck QC request look like?*
The example labeled Deck Review is "Review this pitch deck for errors, inconsistencies, and missing data". It refers to a particular deck and asks about three things: errors, inconsistencies, and data that is missing.

*Is review limited to pitch decks?*
It is not. According to the listing, the Financial Analysis plugin is used to review financial models too.